After a model upgrade, every request from a financial-modeling copilot fails with a 400. Its shared request builder always writes a reasoning setting, turned on for analysts' deep questions and turned off for quick lookups. The developer flips the flag both ways and both fail.

The new model is Claude Opus 5.5 (`claude-opus-5-5`), which launched on September 22, 2026 with always-on adaptive thinking that can't be disabled. On this model, each of these forms returns a 400 error:

```
thinking: {"type": "disabled"}
thinking: {"type": "enabled", ...}
```

No choice between those two values will succeed, so the builder should omit the `thinking` field entirely for Claude Opus 5.5. The distinction between quick lookups and deep questions moves to the effort parameter, which is how thinking depth is controlled on this model.